**Q: If a plugin version is scanned a second time, `content_scan.status` goes back to `processing`, right? I want to watch for that in the Claude Enterprise Plugins API.**

No, that transition won't appear. `content_scan` on a Plugin object reports the content scan of the served version, the one claude.ai serves to members. After one scan of that version has completed, the field describes the newest completed scan and keeps doing so while a later scan is running. A rescan in progress therefore doesn't show up as `processing`, and the result you read is the most recent one that finished.

There is one exception. While the scan outcome cannot be read, `content_scan.status` is `errored` instead, so a version that has already been scanned can still report `errored`.